**Q: How much should I trust the numbers in a plan from the claude-for-legal Law Student `study-plan` skill? Which parts are guesses?**

The skill, part of Anthropic's anthropics/claude-for-legal repository, takes the position that a plan is "opinion, not doctrine," and it tells Claude to state clearly what is an estimate. Time-per-topic figures fall in that category. They are general guidance based on typical commercial prep-course weightings, and the skill has them flagged as estimates because your real pace will differ. Subject weightings are treated differently. Those come from the weak subjects you reported yourself and from your session history, so the skill has Claude state them with confidence.